A Python developer planning to use Claude's computer use tool, or its browser use tool, can run either one with the Anthropic Python SDK, the library installed by `pip install anthropic`. The SDK supports tool use in general, and for these two tools in particular the feature to look for is called the SDK toolsets.